**Must I type a command every time I want Claude API guidance in Claude Code?**

*I was told skills have to be installed and then called by name. Is that true for the API one?*

Neither step is required. The `claude-api` skill, which supplies Claude with up-to-date reference material for the Claude API and its SDKs, ships bundled with Claude Code and needs no installation. It activates automatically when your project already imports an Anthropic SDK (`anthropic` for Python, `@anthropic-ai/sdk` for TypeScript/JavaScript) or when you ask Claude to help build something with the Claude API.

Direct invocation is there when you want it:

```text
/claude-api
```

The skill does not activate for general programming tasks, ML/data-science work, or code that imports other AI SDKs.